Overwrite the stored refresh token each time a user completes another sign-in with Claude (beta) and approves offline access, which lets the app keep its access. The reason is that such a sign-in ends the tokens issued before it, so older refresh tokens are of no use. What survives, for sign-ins using only sign-in scopes, is the lasting link between app and account: it adopts the newly granted scopes under its original ID. That link is the user's sign-in connection.